**Diagnostics in Agent Skills clients**

Diagnostics are the warnings and errors that an Agent Skills client, meaning an agent or development tool that loads skills, produces while parsing and validating `SKILL.md` files. The client should record them so they can be surfaced to the user, whether in a debug command, a log file or the UI. Recording a problem is separate from refusing a skill: cosmetic issues should not block a skill from loading.